**Spend (UTC) in `/usage`**

**Spend (UTC)** is the heading in Claude Code's `/usage` under which a developer with no applicable spend cap sees their estimated spend through a Claude apps gateway. An example:

```text
$13.06 today · $80.76 this week · $272.06 this month
```

It appears on a gateway that has an `admin:` block in `gateway.yaml`, and it requires v2.1.319 or later on both the developer's machine and the gateway server.